**Questions and answers about Flourish Financial for Claude**

*What is it, and where is it listed?*
Flourish Financial is an entry in the Claude marketplace at claude.com/marketplace/plugins/flourish-financial. It offers secure access to Flourish client data, and analysis of that data, from inside Claude. The Flourish MCP Server, which exposes Flourish functions to Claude as tools, provides the link.

*Who is it built for?*
The listing addresses financial advisors. It says they can use the server to look up client details, handle invitations and review account information while working directly in Claude.

*What gains does the listing claim?*
It names three. Routine analysis can be accelerated, client meeting prep can be streamlined, and recurring tasks can be supported once Flourish is connected with Claude.

*How is client information said to be protected?*
The listing credits permission-based access, which it says keeps client information protected while firms get the benefit of AI-driven discovery.

*How many tools does the server expose?*
There are nine:

```
flourish_get_me
flourish_get_pending_invitations
flourish_get_rates
flourish_get_user
flourish_invite_user
flourish_list_users
flourish_search_users_by_email
flourish_search_users_by_id
flourish_search_users_by_name
```

*Which of them search for users?*
The last three in the list do, by email, by ID and by name respectively.